The beta Safety Cases API on Claude Platform may answer a list request with 401, 403, or 404. Any of these means that the Console Admin API key cannot list Safety Cases. First confirm that the request carried the whole key. Then create another Console Admin API key and send the request again. If the new key gets a 403 or 404, the API isn't available to your organization.